The MCP Agent Flow is the four-step path that the Zoom plugin's Recording & Transcription guide lays out for an AI agent retrieving Zoom recording content. In step one, the agent invokes a search tool. In step two, MCP searches meetings or recordings by context. In step three, MCP retrieves transcript-capable recording details. In step four, the agent either fetches the transcript file or uses the summary context that was returned.